Hand-written HTTP calls to Azure's token endpoints are about to be merged into a hiking-trail conditions bot, even though the project already depends on the Azure Identity client library. A reviewer points out the shorter path to the Claude API.

For Workload Identity Federation, which swaps a Microsoft Entra token for a short-lived Anthropic access token, a workload that already uses that library can get the token from `DefaultAzureCredential` with the scope `api://<APP_ID>/.default`. Here `<APP_ID>` is the client ID of the app registration representing the Claude API audience.

The token is then supplied through the Anthropic SDK's identity token option, such as `identity_token_provider` in Python or `identityTokenProvider` in TypeScript. Endpoint selection becomes the library's job, and it picks the right one on every Azure platform, including Azure Kubernetes Service (AKS) with Entra Workload Identity.